Unified Claude, which combines chat and Cowork in Claude Enterprise, lets users revise and repeat work. After reviewing what Claude made, a user can ask for edits in the same conversation. The user can also ask Claude to run the same task on a schedule, provided the organization has turned on scheduled tasks for that user.